A team building a contract-drafting assistant routes its summarizing jobs to whichever model a background worker happens to be configured with. After a second round of summarizing, the thinking on an older retained turn fails, even though the latest round ran on claude-opus-5-6.

In Claude API compaction (beta, header `compact-2026-09-04`), thinking in kept turns, the turns that follow the compaction block, stays valid only if the compaction request ran on a model with preserved thinking. That condition reaches back to every compaction since the thinking block was produced. A turn kept through two compactions needs both to qualify, so one earlier run on a model without preserved thinking is enough to break it.

A simple fix is to send each compaction request to the model the conversation uses. If the chat runs on claude-opus-5-6, the worker compacts on claude-opus-5-6 every time.